**The phase-started event gives me an opaque `wrph_` string and no label. How do I show users something readable?**

Look the string up. In Claude Managed Agents (beta), a phase event identifies its workflow run (the execution of an agent-written program) by `workflow_run_id` and its phase by `workflow_run_phase_id`:

```json
{
  "type": "workflow_run.phase_started",
  "id": "sevt_01def...",
  "workflow_run_id": "wrun_01J8XkN5uT3vHpLqRfWdY2",
  "workflow_run_phase_id": "wrph_01Kd3a1f3",
  "processed_at": "2026-10-09T14:01:46Z"
}
```

Names live in the `phases` list of the run's `workflow_run.created` event, so keep that list and match `workflow_run_phase_id` against each phase's `id`. The value is an `id` from `phases`, but the API doesn't guarantee it, so your display needs to handle a phase that isn't in the list.